**Q: There's a "conclusion line" at the end of a `/claim-chart` chart, so I take it Claude says who wins?**

It is not supposed to. The conclusion line required by the `/claim-chart` skill in Anthropic's claude-for-legal Litigation Counsel plugin reads *"This skill does not conclude."* It goes on to list three groups: elements that are mapped or supported, elements needing evidence or in a gap state, and elements that are construction-dependent (patent mode) or disputed (civil mode). The line ends with "Attorney judgment required." A separate citation-verification item follows it, stating that every pin cite, case, column/line reference and deposition page:line reference must be verified against the material it cites.